**Questions and answers: labels, signatures and review in the legal-clinic `status` skill**

The `status` skill, part of the legal-clinic plugin in Anthropic's anthropics/claude-for-legal repository, drafts case summaries for clients, supervising professors and courts. Each kind of draft carries its own markings.

*Who signs a client letter?* The student does, as "Law Student, Certified Legal Intern", under the supervision of the named supervising attorney. Because some jurisdictions demand specific forms, the skill says to consult the jurisdiction's student practice rule for required sign-off language.

*Can the letter go out as drafted?* It cannot. Sending is classed as a consequential action and is gated by the supervision workflow under `## Supervision style` in the plugin's CLAUDE.md config. The Part 0 role check, confirming that a licensed supervising attorney owns the setup, reinforces that gate. The draft must first be reviewed per the supervision protocol (queue, flag or lighter-touch), and internal labels like `[AI-ASSISTED DRAFT]` and `[VERIFY]` must be removed from the client's copy.

*What does the note on an internal report ask for?* It marks the report as an AI-assisted draft and asks the student to revise the "Student's assessment" section in particular. That section should show the student's own view of strengths, concerns and strategic questions, and a summary of notes does not do that.

*How is a court draft marked?* Its banner states that court filings always require professor review before filing. The draft follows local rules, with a caption, a signature block for the student attorney under the professor's supervision, and a certificate of service if it is filed. A closing `[VERIFY]` note calls for checking caption format, local status report requirements and service requirements against the court's current rules.